A podcast summary tool calls the Claude API, saves the text and discards the rest of the response. Its developer plans several cost changes, but she has no access to her organization's usage and cost reports and no way to tell whether a change helped.

Her first change should be logging `response.usage`, the token usage returned with each response. Adding that logging counts as a free win in its own right: it leaves output quality untouched, and it ships as its own diff like any other cost lever.

Once in place, the log becomes the measurement channel for everything that follows when the reports aren't available. She records `response.usage` for each summary, then applies later changes one at a time, such as prompt caching or a trimmed prompt, comparing cost per task with the previous configuration she kept.